Mobile signal at festival grounds is patchy, and a food-truck fleet's tablet app often drops its link to a Claude agent that reorders supplies. After coming back, the app replays every request it remembers, including stale ones.

Claude Managed Agents tells a reconnecting client what is outstanding in a paused session. Find the latest `session.status_idle` event and read `stop_reason.event_ids`, which lists the custom tool calls (requests that your application executes) to answer. Two kinds of call get skipped: one whose thread has terminated, and one that already shows a result the app didn't send.

A call that the app approved earlier still shows `ask`, so it checks the session's events for its confirmation and sends only the result. If the agent uses async tools, the list can be incomplete, because the latest idle event might not list a waiting call.